**Q: Claude for Government says "Single sign-on isn't configured for your organization yet." I assume our domain verification failed and I need to redo the DNS record?**

The domain is fine. This message means the email domain is verified but no identity provider is connected to the tenant. Members sign in through your agency's identity provider, such as Microsoft Entra, Okta, or ADFS, which needs to support SAML 2.0 or OpenID Connect (OIDC).

The fix is for a tenant administrator to connect single sign-on on the Identity and access page: register Claude for Government as an application in the provider, then enter the provider's connection details. Primary Owners and tenant administrators who see this message can use the emailed link.